**Where do I see what my API calls are using and costing?**

*I just started building on the Claude API and have no idea where to check how much I'm using or spending. Is there a dashboard?*

Yes, the Claude Console has cost and usage reporting for managing your API usage and what it costs. It lives on two pages. The Usage page, at platform.claude.com/usage, breaks down API usage across models and API keys. The Cost page, at platform.claude.com/cost, shows your spending across models. Go to the first for token counts and to the second for money spent. Both are visible to users with the Developer, Billing, or Admin role.